A freelance web developer has agreed to add weather features to a sailing club's website. The club wants weather data, map pictures, interactive maps and, perhaps later, updates that arrive on their own. She already plans to use Xweather as the weather provider and wonders whether Claude has a single plugin for the whole job or whether she will need several.

One plugin in the Claude marketplace fits her list. Its name is Xweather API & Maps, and it covers four Xweather products: the Xweather Weather API, Raster Maps, MapsGL and Webhooks. According to the marketplace listing, the plugin builds and runs Weather API request URLs, generates static map images and tile URLs, works with the MapsGL SDKs, and sets up push data delivery. She can find it at claude.com/marketplace/plugins/xweather-api-maps.